The answer to whether Claude sends email or invites by itself in Outlook is no. Anything it drafts, whether a reply or a calendar invite, appears in the native compose form of Outlook and stays there until the user clicks send. Within that limit, Claude can triage an inbox from a single prompt, write replies, and look across calendars to find time. Anthropic's name for this app is Claude for Outlook, one of the four apps in Claude for Microsoft 365.